Priya runs a code-review agent built on the Claude Agent SDK across several machines. When a reviewer comes back with a follow-up and the request lands on a different machine, the earlier conversation is missing, so she has been copying files between hosts by hand.

The cause is the SDK's default behavior: it writes session transcripts as JSONL files under `~/.claude/projects/` on the local filesystem, so only the machine that ran the session has them. What she needs is a `SessionStore` adapter, an object that mirrors those transcripts to a backend she owns, such as an object store, a key-value store, or a database. She passes it as the `sessionStore` option in TypeScript or `session_store` in Python. A session created on one host can then be resumed on another, provided the second host runs from a matching working directory.